**Production work orders and maintenance work orders**

Production work orders and maintenance work orders are separate fields with separate names in the handoff contracts of the Claude for Manufacturing plugin, the files that define what one skill emits and another consumes. The two are different records, even though the two systems that hold them use the same word. The separation is part of the contract rule "Identifiers carry both forms".